An operations manager at a law firm enters a correctly formatted address for the proxy that Claude should call, yet the form won't save it. It says only that it couldn't check the address.

On Claude Tag's **Federated agent access** page, the **Connect a gateway** and **Connect an authorization server** dialogs both load the organization's existing connections before registering an address, to make sure it doesn't clash with a connected gateway or authorization server. If that list doesn't load, the dialog won't register an address it couldn't check. The gateway dialog shows "Couldn't check the address against your authorization servers. Close this dialog and try again." The server dialog shows "Couldn't check the addresses against your gateways and servers. Close this dialog and try again."

He should close the dialog and open it again. If the message persists, he reloads the page, then contacts the firm's Anthropic account team.